**Q: One of my plugin's settings should accept only a few fixed words. How do I reject typos in bash?**

Use a `case` statement that lists the allowed values and treats everything else as an error. The plugin-settings parsing guide in the plugin-dev toolkit (anthropics/claude-plugins-official) does this for a `mode` field read from the YAML frontmatter of a Claude Code plugin's `.claude/plugin-name.local.md` file:

```bash
FRONTMATTER=$(sed -n '/^---$/,/^---$/{ /^---$/d; p; }' "$FILE")
MODE=$(echo "$FRONTMATTER" | grep '^mode:' | sed 's/mode: *//')

case "$MODE" in
  strict|standard|lenient)
    # Valid mode
    ;;
  *)
    echo "Invalid mode: $MODE (must be strict, standard, or lenient)" >&2
    exit 1
    ;;
esac
```

The words `strict`, `standard` and `lenient` are the guide's example values. Anything else falls to the `*)` branch, which prints an error to stderr and ends the script with `exit 1`.